Displaying an answer from `client.beta.messages.create` means picking the readable part out of an array of blocks. When the Claude API's compaction beta is on (server-side summarization for Fable / Mythos 5/5.1/5.2, Opus 4.6+ and Sonnet 4.6+), that array can contain a `compaction` block besides the text, so TypeScript code searches by block type:

```typescript
const textBlock = response.content.find(
  (b): b is Anthropic.Beta.BetaTextBlock => b.type === "text",
);
return textBlock?.text ?? "";
```

If nothing matches, `?? ""` yields an empty string. The guard narrows the result to `Anthropic.Beta.BetaTextBlock`.